Whether a 10,000-byte secret fits in a Claude Tag Bundle credential depends on the field that carries it. It is too large for a `password` or a header's `value`, which stop at 8,192 bytes, so the Claude Tag API (beta, Claude Enterprise organizations only) would answer `400` without an error code. It is within the size limit for `key` and `private_key`, each of which allows 65,536 bytes and fails the same way above that.